A developer at a concert-ticketing site builds two log filters with a simple rule: writes go under one audit log type, reads under the other. Paused deployments and key lookups keep landing outside the filter she expects.

Claude Models on Google Cloud (Anthropic managed) does not divide audit logs by HTTP method. Google Cloud records these routes in Admin Activity audit logs:

- the encryption key routes under `/v1/organizations/external_keys`, including the `GET` ones
- `POST /v1/compliance/review/cases/{id}/respond`, which answers and closes a Safety Case

Memory store, deployment, Dreams (a research preview feature), usage report and compliance read routes use the Data Access type. A write such as `POST /v1/deployments/{deployment_id}/pause` is therefore Data Access, and listing keys is Admin Activity. Data Access logs are off by default, so she turns them on and rebuilds the filters by route.